**Q: Symbols like θ or K in a condensed Clinical Trial Forecast report: allowed?**

A: No. Anthropic's Clinical Trial Forecast skill builds a Monte Carlo simulation model for a trial, and its `condense_part.md` prompt (repository anthropics/life-sciences) bars that model's "own private vocabulary" from the condensed text. The ban covers parameter ids, symbols such as θ, K, W and R, and labels the simulation model gave to a component or a scenario. Claude is told to say what the thing is and, for a scenario, what it assumes. The compression rules repeat the point: a plain-language name must never be replaced with a parameter id or symbol. Standard biostatistics terms, such as conditional power or mixture prior, remain welcome.